`GET /v1/organizations/spend_limits/effective` is the Spend Limits API endpoint that returns every current member of a Claude Enterprise organization. Each member's row holds three pieces of information: the resolved effective spend limit (the limit that applies to that member), a `source` field showing where the limit was resolved from, and the member's period-to-date spend.